Under rule R7 of its social studies reference, Anthropic's `k12-lesson-differentiation` skill lists four types of real above-level extension and requires at least one:

- **New cognitive operation:** a Bloom / Webb DOK shift, where at-level students source or describe and above-level students corroborate, evaluate or construct an argument.
- **Historiographic or disciplinary insight:** a scholarly debate, interpretive tension or methodological question, asking "how do we know" and not just "what happened."
- **Forward-standard preview:** a real analytical demand from the forward-progression standard, not just its vocabulary.
- **Open generative task:** something new that the student produces, such as a historical argument, counterargument, civic proposal or map with a claim.